`id`, in the object of `type` `"user_profile"` that the Claude API returns from `POST /v1/user_profiles`, identifies the record just created for one end customer. It looks like this:

```json
{
  "type": "user_profile",
  "id": "uprof_011CZkZCu8hGbp5mYRQgUmz9"
}
```

Save that value on your customer record, and make that record the single place from which every instance of your service reads it. No instance should create a user profile of its own for a customer who already has one.